Component View and Client View are the two ways the Zoom Meeting SDK for Web can display a meeting inside a web application. Component View supplies flexible, embeddable UI components and suits custom layouts and React/Vue integration. Client View supplies the full-page Zoom meeting experience and suits quick integration with the standard Zoom UI. These descriptions appear in the Meeting SDK web reference of the Zoom plugin for Claude.